A `session.status_idled` webhook from Claude Managed Agents has four possible meanings: the agent wants a tool approval, a custom tool result or the next message, or the session has paused at its budget. The thin payload does not say which one applies. To recognize the budget case, list the session's events, find the most recent `session.status_idle` event and check whether its `stop_reason` is `budget_reached`. The session object itself has no `stop_reason` field.